Finance at a regional bus operator asks a developer to explain, ahead of time, what unit the company's AI spending will appear in. One team runs a timetable-planning agent through AWS, and another team buys Claude through Google Cloud.

The answer depends on the exact offering. Two of them bill in Claude Consumption Units. On Claude Platform on AWS, a Claude Managed Agents session produces token charges and runtime charges, and both convert to Claude Consumption Units at the standard rate. Claude Models on Google Cloud (Anthropic managed) bills usage in Claude Consumption Units as well.

The developer should check that the AWS team means Claude Platform on AWS and not Amazon Bedrock. On Bedrock, AWS bills Claude Managed Agents usage, and Anthropic's listed Managed Agents rates don't apply there.